**Isn't Claude Code's security-guidance plugin just grepping for things like `eval(` and `pickle`? That would never spot a missing permission check.**

The string match is only the first of three layers. It runs on each file edit and involves no model. At the end of each turn (one round of Claude working and replying), the plugin also sends the turn's git diff to a separate Claude review focused on security. That review catches issues a string match cannot, for example:

- Authorization bypass
- Insecure direct object references
- Injection
- Server-side request forgery
- Weak cryptography

A missing permission check that lets someone bypass authorization is therefore within its reach. The review needs a git repository, and the review model can still miss issues.